**No `auto mode server check` line in the log. Where do I start?**

Start with the session itself. Confirm two things: that it actually ran the test command while in auto mode, and that it did so on Claude Code v2.1.341 or later. The check, which reports whether auto mode's server-side classifier review reached a session on a self-hosted runner, requires that version on the runner as well as in the session.

A valid test selects **Auto** in the mode dropdown at claude.ai/code and has Claude run a shell command that writes a file:

```bash
touch /tmp/auto-mode-check
```

Once mode and version are confirmed, move on to the proxy or gateway, the wrapper script, and the runner's warnings. Self-hosted environments are in public beta on Team and Enterprise plans.